The `paths-ignore` filter on the push trigger excludes the lockfile from the changes that start an `ant apply` workflow in GitHub Actions:

```yaml
on:
  push:
    branches: [main]
    paths-ignore: [claude-lock.json]
```

Such a workflow uses the `ant` CLI to update Claude API resources and finishes by pushing the refreshed `claude-lock.json` to `main`, the very branch it watches. With the filter in place, that closing commit does not start the workflow again.